registry-sync is a component of Legal Builder Hub, a Claude marketplace plugin that finds, evaluates and installs community legal skills. It performs a periodic check of the watched registries, looking for skills that are new or have been updated. Notifications are posted according to the user's update preferences. registry-sync runs when the user says "sync registries" or "anything new", and it can also run on a schedule.